A stateless API, which is what the Claude API is, leaves conversation storage to the caller. Your application holds the history of user and assistant turns and places the whole of it in `messages` on every request. One exception exists: when you use a message thread, resending the full history is not required. The Python call below carries an earlier exchange along with the new question.

```python
response = client.messages.create(
    model="claude-opus-5-6",
    max_tokens=1024,
    messages=[
        {"role": "user", "content": "Suggest a name for my cat."},
        {"role": "assistant", "content": "How about Juniper?"},
        {"role": "user", "content": "Give me a shorter one."},
    ],
)
```